**I was hoping to pull the OAuth client secret out of `token_endpoint_auth` on a vault credential. It's under `client_secret_basic`, isn't it?**

No, there is nothing there to read. In the `anthropic_beta_vault_credential` data source of the Anthropic Terraform provider (public beta), `auth.mcp_oauth.refresh.token_endpoint_auth` has three nested attributes: `client_secret_basic`, `client_secret_post` and `none`. Each of the three has no fields of its own, so neither `client_secret_basic` nor `client_secret_post` exposes a client secret value.

That fits the data source as a whole, because sensitive fields of a vault credential are never returned in responses. The OAuth client ID used for refreshing the access token is readable, one level up, at `auth.mcp_oauth.refresh.client_id`.